**When to choose `clear_tool_uses` over `clear_thinking`**

`clear_tool_uses`, also called tool clearing, is the right context editing edit when an agent's context is bloated by a large tool result that is no longer needed. Context editing is the beta Claude API feature (`context-management-2025-06-27`) for pruning stale content. Its other edit, `clear_thinking`, removes thinking blocks from prior turns, so it would leave something like a 135K-token ledger returned by a tool in place.